`budget` is an optional field on the Claude Managed Agents session-create body that sets a hard spending cap for that session. It can be added at creation time only. Its `amount` is whole US cents written as a string, so `"200"` means $2.00. The cap is priced at public list rates and can be overshot by the request in flight.

```json
"budget":{"type":"limit","max_list_cost":{"amount":"200","currency":"USD"}}
```